A job set for 9:00 may begin as late as 9:30 in self-hosted Claude Managed Agents if all servers are occupied, because messages from people take priority over scheduled runs for up to 30 minutes. The run does start after the wait. A schedule that falls due repeatedly during the delay produces a single run. Where this happens often, add another server or raise `scheduler.max_concurrent_turns`.